# What counts as an authentication error in Claude Code

The authentication category of Claude Code runtime errors is wider than a failed login. It contains several families of messages.

The first family concerns credentials and request headers. `Could not resolve authentication method`, `Invalid API key` and `Your apiKeyHelper script is failing` belong here, along with three messages that say what to repair: `Invalid auth token · Fix external auth token`, `Invalid ANTHROPIC_CUSTOM_HEADERS · Fix the environment variable` and `Invalid request header from the environment · Fix the environment variable`.

A second family reports blocks at the level of the organization. Examples are `This organization has been disabled`, `Your ANTHROPIC_API_KEY belongs to a disabled organization`, `Your organization has disabled API key authentication`, `Your organization has disabled Claude subscription access` and `Claude Code has been disabled for your organization`.

The third family is easy to overlook because most of its wording says nothing about signing in. `Scheduled tasks are off for your organization` and `Routines are off for your organization` are authentication errors, and so are `Your organization's settings need an update`, `Couldn't load your organization's settings. Check your connection` and `Restart Claude Code to finish signing in`.

Some messages sound like authentication errors and are classed elsewhere. `Sign in again to continue` on a card in the Code tab is a wrapper and IDE error, meaning that the program that launches Claude Code prints it, not Claude Code itself. The same is true of `Sign in again to use Claude Code` in a Code tab banner. The longer message `Authentication required · Sign in again to continue` does belong to the authentication category.